Claude Code usage data that Anthropic aggregated from March to September 2026 showed a change in how developers supply information to Claude. Over that period, developers became about twice as likely to have a tool server connected or to use a skill. They also became a third less likely to paste text into a prompt. Anthropic reported these trends in its article about Claude Opus 5.5 and longer coding sessions.